**Will one connection give me live text previews for every agent in a Claude Managed Agents session? I'd rather not open several.**

It won't. In Claude Managed Agents (beta), the `event_deltas[]` parameter lets you preview text as the model generates it, but a connection previews only the thread it is reading. Setting it on the session-level stream, `/v1/sessions/{session_id}/events/stream`, never shows a child thread's previews.

Each subagent works in its own session thread, and each thread has a stream at `/v1/sessions/{session_id}/threads/{thread_id}/stream`. That stream accepts the same `event_deltas[]` parameter as the session-level one. To watch a subagent write in real time, open its thread stream with the parameter set. Watching two subagents live means two thread-stream connections.